A team building a voice-style trivia game lets players choose among several Claude models. They want answers to start without the model reasoning at length first, so they keep a hand-edited list of which models allow that. The list goes stale whenever a model is added.

The Models API on Claude Platform can replace that list. Since October 15, 2026, `GET /v1/models` and `GET /v1/models/{model_id}` report `capabilities.thinking.types.between_tools`. This field shows whether a model accepts the following request setting, which turns off up-front thinking:

```
thinking: {type: "between_tools"}
```

The game's backend can call `GET /v1/models` at startup, read `capabilities.thinking.types.between_tools` for each model, and send the setting only to models that accept it. To check a single model, it calls `GET /v1/models/{model_id}` instead.